**Refreshing checks titled "(observe mode)" or "Observe mode ended"**

Once a Claude Approvals policy is enforced, open GitHub pull requests whose check title begins with **(observe mode)** or **Observe mode ended** need a new evaluation. The timing is five minutes after the merge that removed `mode: observe`. Pull requests from forks take two extra precautions: read the change before commenting, and include the full SHA of the latest commit. The rerun itself is requested with this pull request comment:

```text
@claude approvals rerun
```